Claude offers a campsite-booking service's new users two ways in, yet a QA analyst finds that the choice makes no difference to what loads next.

In sign-up from your connector, part of signing in with Claude (beta), the dialog box's options are **Continue with Claude** and **Use a different login**. When they work the same way, check three causes in this order:

1. **A logged-in browser.** The server might skip to its permission screen for both options. Log out of the booking service and try again.
2. **An authorization URL with its own `idp_hint` value.** Claude then doesn't add `idp_hint=claude`. Tell Anthropic support that the URL has its own value.
3. **A server that doesn't read the parameter.** Check the code that handles `idp_hint`.